**Q: Am I right that `/demand-draft` in Anthropic's litigation-legal plugin won't go find case law for my letter, and that I should expect blanks where the citations belong?**

That's right. Researching citations is among the things that the `/demand-draft` skill, in the claude-for-legal repository, says it does not do. A `[CITE:___]` placeholder, the marker for a spot that needs a legal authority, stays a placeholder. If you supplied authorities in the intake, the file of demand details that the draft reads from, those authorities are used. Otherwise the blanks remain. The skill gives its reasoning in one line: "Inventing cites is malpractice exposure." Citations pulled from the intake are still treated as unverified until a human runs them through a citator.